If you can read a Claude organization's IP allowlist through the beta Admin API but writes are refused because Anthropic sets the list, the error is 403 `ip_allowlist_changes_disabled`, and Anthropic support is the contact. A call made inside a Claude sandbox whose network access is restricted has to be resent from outside it; that case returns 403 `sandbox_egress_restricted`. Calling from an unlisted address while the allowlist is on returns 403 `ip_not_in_allowed_range`. Switch to a listed address, or retry later when the range was only just added.